**My understanding is that sequence-load turns on deduplication when it saves new Apollo contacts. Is that correct, and what data does it save?**

Correct. The `sequence-load` skill in the Apollo plugin for Claude Code and Cowork creates a contact for each enriched person with `mcp__claude_ai_Apollo_MCP__apollo_contacts_create` and sets `run_dedupe` to `true`. The fields it passes are `first_name`, `last_name`, `email`, `title` and `organization_name`. A phone number is included only if one is available, as `direct_phone` or `mobile_phone`. The skill collects the IDs of all the created contacts, which it uses afterward to enroll those people in the outreach sequence.